**Q: Claude's discovery analysis says the vendor blamed us for the delays. Can I get the vendor's actual wording without digging through every email thread?**

Yes. Continue the conversation with a follow-up prompt asking Claude to extract direct quotes, and say how you want them organized. For example:

```
Show me the specific emails where VendorTech blamed us for each missed
milestone. I want to see their exact words about why they were late,
organized by milestone, so I can compare what they said then versus
what they're claiming now.
```

This pulls the vendor's emails about delays without manual sifting through large documents. Check each quote for accuracy before it goes into a brief or a client communication.